Claude Platform on AWS supports classifier refusals, the result of a safety check declining a request, in two APIs with different statuses: Available in the Messages API and Beta in Managed Agents. The models are identical for both, namely Claude Fable 5.2, 5.1 and 5, Claude Opus 5.6, 5.5 and 5, Claude Sonnet 5.6 and 5.5, and Claude Haiku 5.5. No Claude Mythos model is listed under either API on this platform.